Anthropic's Sales team is the contact for a Claude Console organization that wants single sign-on (SSO) but has no Claude Team or Enterprise plan. Such an organization needs a parent organization, the entity that stores SSO settings, and Console organizations don't get one automatically, so it has to be requested from Sales. After the parent organization has been created, the Identity settings page shows up in Claude Console and SSO setup can go ahead.